**Computer use returns 400 after switching to Claude Haiku 5.5**

*My agent declares `computer_20250124` and sends the `computer-use-2025-01-24` beta header. I only changed the model ID. What broke?*

That tool and header are how Claude Haiku 4.5 does computer use. Claude Haiku 5.5 returns a 400 error for any request declaring `computer_20250124`, and it supports computer use through the `computer_toolset_20260801` toolset. Migrate in three steps:

1. Stop sending the `computer-use-2025-01-24` beta header.
2. Swap the old entry in `tools` for this one:

```json
{ "type": "computer_toolset_20260801" }
```

3. Apply the remaining request and agent-loop changes that Anthropic documents under "Migrate from `computer_20251124`".

The first two steps alone don't complete the move, so include your agent loop in the work.